An existing `ca.crt` in your working directory gets replaced during the Helm repair that moves a Claude Enterprise MCP tunnel to a certificate authority (CA) added by setup (release 3.0.0 or later for research preview tunnels). The cause is the opening command of the certificate check, which pulls the CA out of the `mcp-tunnel` Secret and redirects the decoded result into that file name:

```bash
kubectl -n mcp-tunnel get secret mcp-tunnel -o jsonpath='{.data.ca\.crt}' | base64 -d > ca.crt
```